Delivering production-grade solutions faster is the benefit Anthropic claims for developers who build Claude into their applications. To improve and evaluate prompts, developers use the Workbench; to customize how Claude fits into a solution, they use Anthropic's API. Rich docs and tooling round out the offer, and Anthropic says these can "turn anyone into an AI developer." The list comes from Anthropic's coding solutions page at claude.com/solutions/coding.